**I'm poking around the beta part of the Anthropic Rust SDK and saw something about compliance review cases. Are they read-only, or can my code answer one?**

Your code can answer one. In the Anthropic Rust SDK (anthropic-sdk-rust), the beta group `client.beta().compliance().review().cases()` has two read methods and one method that sends a response:

- `list(CaseListParams)` calls `GET /v1/compliance/review/cases` and returns `Page<BetaComplianceReviewCase>`.
- `retrieve(CaseRetrieveParams)` calls `GET /v1/compliance/review/cases/{case_id}` and returns `BetaComplianceReviewCase`.
- `respond(CaseRespondParams)` calls `POST /v1/compliance/review/cases/{case_id}/respond` and returns `BetaComplianceReviewCase`.

Each of those types is what you receive after awaiting the call. `respond` is the only POST among the three, and it yields the same case type as `retrieve`. Only `list` wraps its result in a `Page`.